Claude Startups, Anthropic's program for early-stage founders, did not move forward with applications that were still in review when its current cohort filled up. Anthropic says it has emailed everyone affected. Although there was no space for more members in this cohort, Anthropic encourages those applicants to apply when applications open for the next one.